The Gmail inbox traps guide, part of Anthropic's Small Business plugin, requires that an empty Gmail label search always be cross-checked. If the search returns nothing but `list_labels` says the label has messages, then in the guide's words "the query is wrong, not the inbox." Skills are told never to report "no messages" on the strength of a single empty label search.